**`--ref <branch>` in the Claude Code CLI**

`--ref <branch>` bases a new Claude Code session's checkout on a named ref. It is used together with the `--environment` flag, and it requires Claude Code v2.1.224 or later.

```bash
claude -p "Run the smoke test" --environment ccpool_abc123 --ref main
```

In this command, the new session is started with the environment `ccpool_abc123`, and its checkout is based on the ref named `main`.